# XML Tags as Delimiters in Prompts for Claude

A prompt for Claude on Amazon Bedrock is often built from a template: fixed instructions plus placeholders that are filled with data before the prompt is sent. Filling those placeholders is called interpolation. As a prompt takes on more content, Claude can sometimes find it hard to work out which pieces of text belong together or what each part is supposed to represent. XML tags are a simple remedy. They add structure and clarity, and they are especially helpful when the interpolated data is large.

Take a prompt that asks Claude to analyze 20 pages of sales records. If nothing marks where the records begin and end, Claude might have trouble telling the instructions apart from the data to be analyzed. Enclosing the records in a pair of tags separates the two parts clearly:

```
<sales_records>
{sales_records}
</sales_records>
```

The pattern has three lines. An opening tag describes the content, the template variable sits on its own line, and a closing tag with the same name ends the block. When the template is filled, the records replace `{sales_records}` and land between the tags.

Used this way, the tags are delimiters, meaning markers that show where one part of a text stops and another starts. They help Claude understand both the structure of the prompt and the intent of the person who wrote it, which leads to responses that are more consistent and more accurate.

Despite the name, no official XML specification governs the tag names. The author of the prompt invents them, and descriptive names such as `sales_records`, `data` or `records` are all allowed.